A sales analytics app has Claude run code that cleans data and writes intermediate files. Long jobs stop partway, and the developer's code resends the conversation to carry on. After that, the files written earlier in the job are gone.

The missing piece is the container ID. On the Claude Messages API, a server-tool loop that hits its iteration limit returns `stop_reason` `pause_turn`. If that response includes a `container`, where tools such as code execution ran and keep their files, the next request must send the ID back in its `container` parameter. Without the ID, the request starts a new container and files from earlier in the turn are lost. In Python, for a paused response that has a container:

```python
messages.append({"role": "assistant", "content": response.content})
response = client.messages.create(
    model="claude-opus-5-6",
    max_tokens=4096,
    messages=messages,
    tools=[{"type": "code_execution_20250825", "name": "code_execution"}],
    container=response.container.id,
)
```

With Resumable Messages (beta) enabled, a paused turn is continued with its resumption token.